A florist's order-taking bot rewrites old messages whenever a customer changes the delivery date, and it stores only the visible text of each reply. On busy holidays, overflow requests go out through a second, unrelated account. The bot runs on Claude Opus 5.5 and is headed for Claude Opus 5.6.

Each shortcut conflicts with a migration step. Earlier turns must remain unchanged, so a new date belongs in a new message. Every thinking block must be sent back, so the store has to keep them. These two rules apply from Claude Opus 5.5, 5, 4.8, 4.7, 4.6, 4.5, and 4.1, and from Claude Sonnet 5.5 and 5.

With several accounts in use, each conversation must also stay in its original account or a linked one. That step is listed for the same Opus models and Claude Sonnet 5.